The macOS Join/Start Pattern in the Zoom plugin closes its guardrails with a rule on how meetings finish: "Explicitly handle leave/end transitions for cleanup." A Zoom Meeting SDK app on macOS should have explicit handling for two transitions, leaving a meeting and a meeting ending, and the stated purpose is cleanup. The Zoom plugin is a Claude plugin under `partner-built/zoom-plugin` in Anthropic's knowledge-work-plugins repository on GitHub.